`/config` depends on which device you type it from in a Claude Code Remote Control session. In the Claude mobile app, passing `key=value` sets a setting, and running it with no argument lists the keys you can set. On the web at claude.ai/code, `/config` opens **Settings > Code** instead of doing either.